**Q: I thought a domain claim was the only reason the Compliance API hides someone's Claude preferences. One member never had a claim, only an account data move that she didn't complete. Why are hers blank?**

Account moves are a second reason. `GET /v1/compliance/organizations/{org_uuid}/user_preferences`, the Claude Compliance API's beta endpoint for Enterprise organizations, also withholds values for any member who started moving their account's data into an organization before September 1, 2026 (UTC). The rule applies even if the move never finished, so check when she started it. Both her "Instructions for Claude" text and her Cowork "Global instructions" text are withheld in that case, and she counts as having set neither. She is then absent from the default list and shows `null` values under `include_unset=true`.